**Deciding next quarter's channel budget**

Before shifting budget between channels for next quarter, a person needs to know which channels performed best and which performed worst. Given the campaign performance data, Claude can pick out both ends and follow up with specific budget reallocation recommendations. On Claude Academy, this use of Claude is listed among the tasks to try as "Analyze campaign performance."